Analysts using a network-traffic triage assistant can pick the model from a dropdown at any point in a chat. The organization is verified for Claude Mythos 5.2 and offers it alongside Claude Mythos 5. The developer wonders whether switching mid-chat needs special error handling.

The answer depends on direction. The model's reasoning travels in `thinking` blocks in the message history. Claude Mythos 5.2 can read the blocks that Claude Mythos 5 wrote, so a chat that moves from `claude-mythos-5` to `claude-mythos-5-2` keeps its earlier reasoning.

Going back is different. Claude Mythos 5 can't read blocks from Claude Mythos 5.2. The API drops those blocks and the request succeeds, so there is no error to catch. Claude Mythos 5 just continues without that reasoning, which the app could mention when an analyst selects the older model.